**Returning to find patch files and no commits**

A developer who stepped away from an eval-based latency search on a Claude API project finds the chosen result's changes waiting as separate patch files, one per change. Had they been present, the changes would have come as uncommitted edits, applied singly. Either way, committing waits for their approval, and the trial settings were confined to the test runner or a flag while measuring went on. One task remains after cutover: reading production timing logs at the chosen percentile. That is how a measured latency search delivers its changes.